**Claude as a thinking partner**

Claude is presented on Claude Academy as "your thinking partner for big ambitions." Three kinds of work sit behind that phrase, and all of them take place in conversation. A person can work through a problem with Claude, pressure-test a draft with it, or use it to make sense of a dataset. The Claude product page on Claude Academy opens with this description before pointing to starter material such as Claude 101.